**Migration guide: from the Go tool runner to a hand-written loop**

The Anthropic Go SDK's tool runner (`BetaToolRunner`, beta) drives tool use automatically and is the recommended default. A manual loop suits cases such as custom logging or conditional execution. Three things change when a program moves to one.

*The endpoint.* Anthropic's sample manual loop imports `github.com/anthropics/anthropic-sdk-go/v2` and calls the non-beta `client.Messages.New`, where the runner comes from `client.Beta.Messages`. The program now owns the conversation, so every request carries the whole accumulated history and the same tool list.

*The schema.* The runner generates a schema from `jsonschema` struct tags. An `anthropic.ToolParam` needs no tags, because its properties are a plain map. `Name` is an ordinary string, whereas `Description` goes through `anthropic.String`.

*The tool list.* `Tools` holds `anthropic.ToolUnionParam` values, so a pointer to each `ToolParam` goes in the union's `OfTool` field.

```go
weatherTool := anthropic.ToolParam{
    Name:        "get_weather",
    Description: anthropic.String("Get current weather for a city"),
    InputSchema: anthropic.ToolInputSchemaParam{
        Properties: map[string]any{
            "city": map[string]any{"type": "string"},
        },
    },
}
tools := []anthropic.ToolUnionParam{{OfTool: &weatherTool}}

// inside the for loop
resp, err := client.Messages.New(context.Background(), anthropic.MessageNewParams{
    Model:     "claude-opus-5-6",
    MaxTokens: 16000,
    Messages:  messages,
    Tools:     tools,
})
```

The work that the runner did now appears as steps in a `for` loop, in a fixed sequence:

1. Send the request shown above.
2. Append `resp.ToParam()` to `messages`.
3. Print any text blocks.
4. Run `continue` if the stop reason is `pause_turn`.
5. Run `break` if the stop reason is anything other than `tool_use`.
6. Execute the tool calls and append their results as a user message.

Async tools also need a manual loop, since the runner does not support them, but they follow a different pattern from these six steps.